A file check verdict is the AI security server's reply to a file frame, the request describing a claude.ai upload in Inference hooks (beta, Claude Enterprise). With verdicts enforced, `allow` lets the file proceed as usual, and `deny` refuses that upload, so Anthropic doesn't store the file or pass that upload to Claude. The reply is due within the organization's **File verdict timeout (ms)**. Without an answer from the server, **Failure handling** determines what happens to the upload.